Support needs two items to help with a Claude API thinking problem, such as a 400 `invalid_request_error` about modified blocks or an invalid signature. One is the error message from start to finish, without trimming. The other is found in the headers of the response that carried the error, so capture it when the call fails: the `request-id` header.